The time a plugin marketplace's last completed synchronization attempt ended is recorded regardless of whether that attempt succeeded or failed, so the timestamp alone does not indicate success. A repository-backed marketplace still awaiting its first synchronization shows its creation time instead, and a marketplace not synchronized from a repository shows null. This RFC 3339 value is `last_sync_ended_at`, a read-only attribute of the items that the `anthropic_beta_plugin_marketplaces` data source returns in the Anthropic Terraform provider.